A review session that can write or read files cannot delete them, and one that can delete has no other S3 action apart from listing versions. The review role of a Claude Platform customer's Enterprise Frontier Safeguards (EFS) S3 bucket achieves this split through the job name that Anthropic gives each session, called the source identity, which shows up in CloudTrail. All non-removal grants go in full to `anthropic-efs-review-cases` and likewise to `anthropic-efs-review-responses`. Permanent deletion of review cases, summaries and notices belongs solely to `anthropic-efs-review-removal`.